Writing tests for an animal shelter's volunteer-coordination bot, a developer reaches an awkward case: what should come back when the notes folder is inspected before a single note exists? Her draft asserts a "not found" failure.

That assertion is wrong for the Claude memory tool, which keeps files under `/memories` in storage the application controls. The first `view` of `/memories` on an empty store is not an error.

```json
{
  "command": "view",
  "path": "/memories"
}
```

`BetaLocalFilesystemMemoryTool`, the ready-made local-filesystem implementation in the Python and TypeScript SDKs, shows the pattern. It creates the memory root before Claude's first call. Its reply is the list header, "Here're the files and directories up to 2 levels deep in {path}, excluding hidden items and node_modules:", followed by one size-and-path line for the empty directory itself. Her test can expect those two lines.